**Q: I finished the prompt methods in Claude Academy's Introduction to Model Context Protocol course. How do I try them out in the CLI?**

Type a slash (`/`) in the course's example CLI. The prompts available from the Model Context Protocol (MCP) server then appear as commands. Choose one such as "format" and the CLI asks you to pick from the available documents. In the course example, the dropdown lists deposition.md, report.pdf, financials.docx, outlook.pdf, plan.md and spec.txt, and choosing plan.md gives the command `/format plan.md`. This works once the Python client's `list_prompts` and `get_prompt` methods are implemented, since they let the client list the server's prompts and retrieve one with its variables filled in.